A freelance mobile developer named Odette has a new weather service token and an old `.env` file full of keys. She wonders which requests to Claude fit the secrets plugin she is looking at.

That plugin is 1Password Developer Tools, and the relevant component is `1password-environments`, which manages secrets in 1Password Developer Environments. Its description in the Claude marketplace says to use it when the user asks to:

- import or mount a `.env` file
- list or create an Environment
- view or add Environment secrets
- store an API key or token

Both of Odette's tasks appear on that list. Asking to import her old `.env` file matches the first case, and asking to store the weather service token matches the last. Asking to create an Environment for her app is covered as well.